**Q: We add a style reminder every turn and strip it afterwards. Sending it less often is just plumbing, right?**

No. Injecting a reminder and then stripping it edits earlier turns, which breaks preserved thinking: the Claude API check, on models such as Claude Fable 5.2 and Claude Haiku 5.5, that replayed `thinking` blocks match the conversation that produced them. But cutting the number of reminders changes what Claude is told, so that fix is not behavior-preserving and needs an eval.

Moving a file out of the `system` prompt falls in the same category, because it changes what Claude is told or trusts. The exception is a safety fix, which goes ahead without waiting for an eval.